Sixty seconds is how long a session container waits before exiting in the self-hosted Docker sandbox of the MongoDB Atlas cookbook for Claude Managed Agents. The count begins at `session.status_idle` with `stop_reason: end_turn`; an event of any other kind resets it. After the exit, the `--rm` flag deletes the container, but the session's volume persists so that a later message in that session finds it again. The sandbox sets no timing of its own here, as this is the SDK's default idle policy.